**Which Zoom meeting identifier expires after 30 days**

Thirty days after its last use, one of the Zoom REST API's two meeting identifiers expires: the Meeting ID, a number that recurring meetings can reuse. The identifier that has no expiry and points to a single meeting instance, generated for each occurrence of a recurring series, is the UUID. The Zoom Plugin, a partner-built Claude plugin, draws this distinction in its API Architecture reference.